**Q: Our API keys call Claude Fable 5.2 without trouble under Legacy ZDR, yet the iOS app using App Attest gets a 400. Is the app misconfigured?**

This is expected for an organization with legacy zero data retention (Legacy ZDR). Claude Fable 5.2 and Claude Opus 5.6 are Covered Models, which require 30-day data retention. An App Attest app's requests to them return a 400 error under Legacy ZDR, even when your Developer API keys can call those models with Legacy ZDR.

To let the app's Claude API requests through, enable 30-day retention for the app's workspace. That setting also covers the workspace's Developer API key requests. App Attest runs through the Claude for Foundation Models Swift package (beta, OS 27 betas).